**Q: I'm on the analyst team. What will the handoff from a prospect intake give me?**

The Analyst Handoff from the prospect-intake skill in Anthropic's Claude for Financial Advisors plugin is an internal document for the firm's analyst team, with three sections. Per-Account Line Items holds the full consolidated detail: account type and custodian, each holding with shares or units, value, cost basis, fees, statement date and restrictions. Data Quality Flags calls out illegible or partial scans, missing cost basis, stale statement dates and duplicate accounts across files, per account or line item. Inferred vs. Read marks figures that required inference as inferred and marks figures from a prior conversation as from that conversation. Everything else is read-off-file by default.